To stop sessions from reaching an Anthropic host that is open by default behind Claude Code's self-hosted Agent Proxy, override the default for the sessions covered by one of your bundles. Two details need attention. An entry for `claude.com` without a path pattern cuts off all paths on that host, and an allow entry for the same host in a different bundle means you must check which of the entries takes precedence. The override itself is made by adding the host to a Claude Tag bundle as a blocked domain.